**Moving a running MCP tunnel stack behind a forward proxy (Claude Enterprise)**

An MCP tunnel stack in Claude Enterprise includes a tunnel client, which holds the connection to Anthropic. The client can send that connection through the network's HTTP forward proxy, which is separate from the stack's own proxy, `mcp-proxy`. For a stack that is already running, the order of the migration matters.

The first request to the network team concerns the forward proxy itself. Whatever proxy carries the tunnel's traffic must place neither a time limit nor a size limit on the connection. The second request is to leave the direct route to Anthropic open during the migration.

That second request exists because of how a misconfigured client behaves. A tunnel client that was never given the forward proxy's address goes straight to Anthropic. The standard connection checks, which search the client's log for `relay authenticated`, still pass. The mistake surfaces later, when the egress policy or the network team shuts the direct route and the client drops its connection.

The test that tells the two situations apart is the tunnel client's `doctor` command, which reports how the client reaches Anthropic. On Docker Compose, it runs from the deployment directory:

```bash
docker compose exec tunnel-client /tunnel-client doctor --config /etc/tunnel-client/config.yaml
```

A passing result covers both `relay.anthropic.com` hostnames. Each one needs a `path` line in which the forward proxy is named, plus an `auth` line beginning with `OK`. The `path` lines begin with `SKIP`, and that is normal, since the `auth` check is the one that tests the connection. Only after this result can the direct route be closed.